After a long day of reading an unfamiliar billing service with Claude Code, a backend developer on API billing wants to know what the session has consumed. He has been guessing from how many prompts he typed.

The `/usage` command answers this. He runs it at the Claude Code prompt and looks under the **Session** heading:

```text
Estimated cost:        $0.55
Total duration (API):  6m 20s
Total duration (wall): 6h 33m 10s
Total code changes:    0 lines added, 0 lines removed
Usage by model:
   claude-sonnet-4-6:  1.2k input, 5.3k output, 940.0k cache read, 50.0k cache write ($0.55)
```

The block lists the estimated cost, both durations, lines added and removed, and a per-model row with input, output, cache read and cache write tokens plus a dollar figure. The cost is an estimate rather than authoritative billing, and on Pro, Max and Ultra plans it is not the user's bill.